The Azure administrators at a veterinary clinic chain named their Microsoft Foundry deployment `team-a-opus`, while the appointment-triage agent names its model `claude-opus-5-6`. The developer, who runs the agent on a self-hosted Claude Managed Agents server, is about to rewrite every agent definition with the local name.

No rewrite is needed. When a cloud account has a model under a different ID from the one the server sends, the `inference.model_id_overrides` setting maps the Claude API ID to the account's ID. On Foundry, a request names a deployment, and the server sends the model ID as the deployment name unless an override exists:

```yaml
inference:
  provider: foundry
  foundry:
    resource: my-resource
  model_id_overrides:
    claude-opus-5-6: team-a-opus
```

The deployment must really be that same model. The server builds each request for the model that the agent names, so both IDs in an override have to name one model.